**Rotated a Claude Tag credential over the API. Can I kill the old key now?**

Not immediately. After you rotate a credential's secret with the Claude Tag API, Claude starts using the new secret within about a minute. Wait a few minutes before you revoke the old secret at the service that issued it.

For an automated rotation, such as one run by a secrets manager, the order is to read the credential and check its hosts and settings, send the new secret with `POST /bundles/{bundle_id}/credentials/{id}`, pause for a few minutes, and only then revoke the old key. The Claude Tag API is in beta and is available to organizations on a Claude Enterprise plan.